Tomasz consults for two clients from one laptop. Unattended Claude Code tasks for both of them land in a single list, and he has been prefixing prompts with client initials to tell them apart.

The `CLAUDE_CONFIG_DIR` environment variable separates them properly. Claude Code stores the state of background sessions under its config directory, which is `~/.claude` by default. When `CLAUDE_CONFIG_DIR` is set, the supervisor, the background service that runs those sessions, uses that directory instead of `~/.claude`. It also runs as a separate instance with its own sessions.

Tomasz points the variable at a second directory before opening agent view, the research preview screen that lists background sessions:

```bash
CLAUDE_CONFIG_DIR=~/claude-client-b claude agents
```

Sessions dispatched there belong to that instance, while a plain `claude agents` with the variable unset uses the supervisor and sessions under `~/.claude`.